An electrician who works for herself asks AI to summarize licensing requirements in her area and gets two tidy pages back. Checking everything feels overwhelming, so she is inclined to check nothing. The regulation research exercise in Claude Academy's AI Fluency for Small Businesses course gives her a concrete starting point. When reviewing the response, she identifies at least two claims that need verification against official sources. The course lists government websites, regulatory bodies and industry associations as such sources. This is part of Discernment, the skill of judging what AI returned. She might pick a stated renewal deadline and a stated fee as her claims. Two is the minimum the exercise sets, so she can identify more.